Every Monday a campground reservation service emails owners a summary of their best customers, written by Claude Opus 5.6 after its script has queried past bookings. Last week an owner received only "I'll query the purchase history and analyze the results," because the job mailed the first text that it saw.

The job uses programmatic tool calling on the Claude API, where Claude calls tools from code in a code execution container (tool version `code_execution_20260120` or later). The sentence came from a paused response, marked `stop_reason: "tool_use"`, which was waiting for a tool result.

The final response of the workflow is different. It has `"stop_reason": "end_turn"`, and its `content` holds a `code_execution_tool_result` block with the script's output, followed by a `text` block with Claude's answer. The job should keep returning tool results while the code is paused, then mail the `text` block from the `end_turn` response.